A warehouse assistant lets Claude call functions to move stock, update counts and print labels. In one run only the first of the expected calls shows up. In a streamed run, the interface waits for a call to finish and it never does.

Both symptoms fit an early stop under strict tool use, the Claude API option that holds a tool's input to its schema through `strict: true`. When a response stops early, a strict tool call that doesn't match its schema is left out, and so are the calls after it. On a stream, that call's block can stay open.

The rule is to run tools only when the stop reason is `tool_use`. The assistant should learn the stop reason before executing anything, and its stream handling shouldn't assume every tool block gets closed.